**Q: Beginner here. I've got a file ID back from Claude's Files API, and I pasted it into my prompt text. Is that how it's meant to be attached?**

The ID belongs in its own content block. For a PDF or text document, the user message's `content` is an array holding a `text` block with your prompt and a `document` block whose source has `type: "file"`. In TypeScript (SDK 0.119.0 or later, no beta header), with `uploaded` returned by `client.files.upload`:

```typescript
const response = await client.messages.create({
  model: "claude-opus-5-6",
  max_tokens: 16000,
  messages: [
    {
      role: "user",
      content: [
        { type: "text", text: "List the action items in these notes." },
        {
          type: "document",
          source: { type: "file", file_id: uploaded.id },
        },
      ],
    },
  ],
});
```

The document's content is billed as input tokens.